Seven developers on an analytics team each connected Claude Code to the same internal tool server by following a chat message, and new hires regularly missed a step. Their lead wanted the configuration to travel with the code. An old note saying the server was "already in project scope" confused matters.

Two Claude Code releases dated April 2, 2025 explain it. Version 0.2.49 renamed the MCP server scopes: the previous "project" scope became "local", and "global" became "user". The old note therefore described what was now called "local".

Version 0.2.50 then introduced a new "project" scope, which let users add MCP servers to `.mcp.json` files and commit them to the repository. The lead added the server to `.mcp.json` and committed that file.